**`allowedPluginMcpServers` in Code sessions**

`allowedPluginMcpServers` is a Claude Desktop on 3P configuration key that holds a list of entries for plugin MCP servers. Once it is set, a Code session doesn't load the MCP servers that users define on Claude Code's side, in `~/.claude.json`, in a project's `.mcp.json`, or with `claude mcp add`. Servers bundled in plugins from marketplaces, or in plugins that users install themselves, connect only when their URL matches an entry in the list.